**Am I right that with the Zoom Web Campaign SDK I should hold off on calling methods until some ready signal arrives after the script loads?**

That's correct, and the signal is the `zoomCampaignSdk:ready` event. The partner-built Zoom plugin for Claude gives the Web Campaign SDK lifecycle in its Contact Center web reference, "Web Lifecycle and Event Model", as four steps:

1. Load the script with an API key.
2. Wait for `zoomCampaignSdk:ready`.
3. Call methods.
4. Subscribe to or unsubscribe from SDK events.

Loading the script and waiting for the event are separate steps, so a call such as `open` or `show` belongs after `zoomCampaignSdk:ready` has arrived, not directly after the script load. The API key is supplied in the first step, when the script is loaded.